**Our ticket template has an "expected improvement" field. I want to add prompt caching to a Claude API call but haven't timed it. Can I enter "~2s" if I mark it approximate?**

Leave the seconds out. A number like that looks like a measurement even with a tilde in front, and a figure in seconds has to come from actual timing.

Until you have timed the change, size it on a three-step scale: largest, medium or small. You could enter "medium, estimated from reading the code, not timed." To earn a figure in seconds, time the current setup beside the change in the same run, on the same tasks and from the same client. If the difference falls inside the noise, record "can't tell."